**Q: So once I finish Integration and Synthesis in the Bio-Research plugin, I should have three deliverables, with the main plan around 4 to 6 pages. Is that right?**

Yes on both counts. Skill 8 of the scientific-problem-selection skill outputs a Complete Project Package made of three documents. Document 1 is the Integrated Project Plan, 4-6 pages long, which includes a timeline, milestones and resource requirements. Document 2, Communication Materials, contains the 3-slide presentation, the 1-page summary, the elevator pitch script and talking points for different audiences. Document 3 is a set of Living Documents, such as the decision tree and risk assessment, which you return to as the project evolves.